Netomi President Justin Wexler predicted that the very idea of a website will change. For thirty years, he said, the internet has been organized around pages, menus, and journeys that someone designed in advance. He expects something closer to stepping into a video game: a digital world that responds to what the customer does, remembers what has happened, and keeps evolving as the customer explores.